# Deciding How to Handle Zoom Recording Status and Consent on Windows

Cloud recording in the Zoom Video SDK for Windows stores session recordings in Zoom's cloud storage. Besides programmatic start and stop, it offers recording status notifications and recording consent handling. The `RecordingManager` example in the Zoom plugin of Anthropic's knowledge-work-plugins repository puts both in one method.

**Where does the handling belong?** `RecordingManager` is built from an `IZoomVideoSDK*`. Alongside `StartRecording()`, `StopRecording()`, `PauseRecording()`, `ResumeRecording()`, `CanStartRecording()` and `IsRecording()`, it has `OnRecordingStatus()`, which the delegate (the class receiving SDK callbacks) calls. Its header includes `<windows.h>` and `zoom_video_sdk_interface.h`, applies `USING_ZOOM_VIDEO_SDK_NAMESPACE`, and declares:

```cpp
// Called from delegate
void OnRecordingStatus(RecordingStatus status,
                       IZoomVideoSDKRecordingConsentHandler* handler);
```

**Which statuses need a case?** The example covers five: `RecordingStatus_Start`, `RecordingStatus_Stop`, `RecordingStatus_Pause`, `RecordingStatus_Connecting` and `RecordingStatus_DiskFull`. Give the last its own message, as the example does, since it means the recording stopped because the disk is full. Any other value falls to a default branch that prints the status.

**Is there consent to handle?** Look at the `handler` argument. The example acts only when the pointer is non-null.

**Accept automatically or ask?** With a non-null handler, the example calls `handler->accept()` without involving the user. Its own comment qualifies that choice: "In production, you may want to prompt the user".